Removing a video, an audio item, an image or a collection corresponds to the tools `delete_video`, `delete_audio`, `delete_image` and `delete_collection`. Three more deletion tools, `delete_index`, `delete_scene_index` and `delete_understanding`, bring the total to seven. They are part of the tool list shown for the VideoDB connector in the Claude marketplace.